An executive assistant is preparing a one-page briefing for a chief executive who will meet three consulting firms about adopting Claude. She needs a line on how each firm presents itself.

All three appear in the Global Premier tier of the Claude Service partners directory, the marketplace page of experts who help organizations roll out Claude. Their entries give her the lines:

- Bain & Company describes itself as a global consultancy that helps "the world's most ambitious change makers define the future."
- Boston Consulting Group says it brings strategic clarity rooted in over 60 years of deep domain knowledge, combined with applied AI shaped by its practitioners.
- Cognizant says it helps clients modernize technology, reimagine processes and transform experiences.

Since these are the firms' own descriptions, she attributes each one to the firm in the briefing.